**I'm on Max, and my Claude Science plugins can't seem to reach public websites. What am I missing?**

Check two switches in **Settings > Capabilities**. Some Claude Science plugins look things up on public websites, and on a Pro, Max, or Ultra plan Claude usually needs both of these turned on to reach them:

1. **Allow plugin-listed web requests**
2. **Use the internet while making files**

If you can't find the second one, look for **Allow network egress**, which is its name in some accounts. Having only one of the pair on usually isn't enough. On Team and Enterprise plans it works differently, because an Owner controls these settings.